All three Claude 3 models, Opus, Sonnet and Haiku, were in use at one early adopter of Claude when Anthropic wrote its case study about the company. Its co-founder credited every successive Claude version with gains in accuracy, speed and task performance. The speaker was Chris Lu, and the company was Copy.ai, a go-to-market AI platform that helps marketing teams generate content.